Priya runs a small team that built a customer-support chat window on Claude through Amazon Bedrock. Testers keep reporting that the app looks frozen: they type a question, press send, and stare at an empty box for 10-30 seconds until the whole answer lands at once. People using a chat interface expect to see a response begin immediately.

The function that addresses this is `converse_stream`, which streams text while the model is still generating it. Pieces of the answer are sent back as soon as they are available, so the chat window can start filling in before the response is finished. In Python, Priya's team calls it on their Bedrock client and reads from the stream it returns:

```python
response = client.converse_stream(messages=messages, modelId=model_id)

for event in response["stream"]:
    print(event)
```